**Q: What does `trade-study-report` do if only some of my design variants have been analyzed, or none of them?**

The variant manifest contract in Anthropic's claude-for-manufacturing plugin gives `trade-study-report` three states to distinguish, based on the optional `analysis_results` field of each variant row.

When the field is absent on every row, no analysis has been run. The skill still produces the scored comparison and clearly marks it judgment-based, not analysis-based. When results are present on some rows, the analysis is partial: the skill scores what is analyzed, reports the gap and never imputes a score. When results are present on all rows, the analysis is complete, and the skill scores normally, citing each result to its source.